A genealogy agent works through census records for hours, and by the two-hundredth exchange its user waits noticeably longer for each reply to begin. The developer has considered trimming old messages but would rather keep the whole investigation in view.

Message threads, a beta feature of the Claude Messages API, are built for this case. They give long-running agents a faster time to first token, which is the delay before a response starts to arrive, and the gain matters most in long conversations. The first request sends the full conversation with `"thread": {"type": "create"}`. Every request after that sends only the new messages and the `id` of the previous response. Each request needs the beta header `message-threads-2026-08-12`. Threads are short-lived and best-effort, so the agent still keeps its own record of every message and resends the history if the thread ends.